**Loading up to 5 skills from one prompt**

Up to 5 skills can be loaded by a single Claude Code prompt when their slash commands lead the line. With `/skill-a /skill-b do XYZ`, for instance, both `skill-a` and `skill-b` are loaded, where previously only the first one would have been. Version 2.1.199 introduced this handling of what its changelog calls stacked slash-skill invocations.